"What keeps you up at night?" is a set of two questions in the `cold-start-interview` skill of the product-legal plugin, in Anthropic's anthropics/claude-for-legal repository. The first asks for the worst case that is actually realistic if a product launch goes wrong: not just "someone sues us," but who, for what, and whether it would stick. The second asks what the GC (general counsel) asks about in every launch review. Whatever the GC always asks becomes a mandatory check on every memo that `/launch-review` produces.